# Troubleshooting: the Claude apps gateway exits on an outbound connection at startup

**Symptom: an OIDC discovery error after `config.load`.** OpenID Connect (OIDC) discovery reads the metadata of your identity provider (IdP) at `/.well-known/openid-configuration`. The error has two causes: `oidc.issuer` is unreachable, or its TLS chain isn't trusted. Confirm from the pod that the issuer is reachable and serves that path. For certificates from a private PKI, set `oidc.ca_cert_pem`.

**When a forward proxy is the pod's only route to the IdP.** The remedy depends on the gateway version and on the network:

| Situation | Action |
| - | - |
| v2.1.227 or later | Set `oidc.use_proxy: true` |
| Before v2.1.227 | Give the pod a direct route to each of the IdP's endpoints |
| The pod also can't resolve the IdP's hostname, or the proxy refuses `CONNECT` to an IP address | Use the proxy-only egress setup, which requires v2.1.277 or later |

**Symptom: startup fails after an upgrade to v2.1.354 or later.** Look for one of these errors:

* `Client network socket disconnected before secure TLS connection was established`
* `outgoing request timed out after 3500ms`
* `SSLV3_ALERT_ILLEGAL_PARAMETER`

These versions open TLS connections with a P-384 key exchange where X25519 was used before, and the errors appear when a server or proxy closes or ignores those connections. Returning to X25519 takes one addition to the gateway's environment variables:

```bash
CLAUDE_GATEWAY_KEY_EXCHANGES=X25519MLKEM768:X25519:P-256:P-384:MLKEM1024
```